**Q: What's the usual way to check that a path is inside the folders my MCP server has been granted?**

Those granted folders are called roots in the Model Context Protocol (MCP), and a typical pattern is a helper function that you write yourself, with a name like `is_path_allowed()`. It does four things:

- Takes a requested file path
- Gets the list of approved roots
- Checks whether the requested path falls within one of those roots
- Returns true or false for access permission

You need a check like this because the MCP SDK doesn't enforce root restrictions automatically. Use the helper in any tool that accesses files or directories, before the file operation happens.